# Porting note: a Managed Agents workflow loop from Python to TypeScript

Teams that move a Claude Managed Agents client (beta) between SDK languages keep the same logic and change the syntax in four places. The loop in question reads a session's events while the agent uses dynamic workflows, where a workflow run handles work with many pieces across several threads.

| Concern | Python | TypeScript |
|---|---|---|
| Open the stream | `with client.beta.sessions.events.stream(session.id) as stream:` | `const stream = await client.beta.sessions.events.stream(session.id)` |
| Iterate and dispatch | `for event in stream:` with `match event.type` | `loop: for await (const event of stream)` with `switch (event.type)` |
| Track open runs | `open_runs.add(...)`, `open_runs.discard(...)` | `openRuns.add(...)`, `openRuns.delete(...)` on a `Set<string>` |
| Catch a refused tool answer | `except anthropic.BadRequestError as error:` | `catch (error)` plus a type test |

**Order.** Both versions open the stream before sending the task as a `user.message`. TypeScript passes the events inside an object, `client.beta.sessions.events.send(session.id, { events: [...] })`, while Python uses the keyword argument `events=[...]`.

**Run tracking.** The value stored is `event.workflow_run_id`. It enters the set on `workflow_run.created` and leaves on `workflow_run.status_ended`.

**Leaving the loop.** A Python `break` under a `case` ends the `for` loop. A bare `break` in a TypeScript `switch` ends only the switch, so the port labels the loop and exits with `break loop`.

**Error handling.** Python's `except` clause selects the 400 refusal of a `user.custom_tool_result` by class. A TypeScript `catch` receives every error, so the port has to narrow it by hand:

```typescript
} catch (error) {
  if (!(error instanceof Anthropic.BadRequestError)) throw error;
  console.log(`Answer to ${event.name} refused: ${error.message}`);
}
```

Without the first line of that block, failures unrelated to a refused answer would be logged and skipped too.